Request-body logs on an LLM gateway for Claude Desktop can contain a user's home folder and other folder paths, permission rules, and a user name such as the login name on the device or the text before the `@` in a Git email address. Git branch, remotes, and changed-file count can be there too, along with Auto mode rules, whether the organization added them or a user did in a Code session. These details are sent so the model provider can judge each action, and they travel in the `safeguards` field.